A reporter covering Brazil's technology scene wants to know where a Claude-based advertising startup said it was heading next. Advolve co-founder João Sobreira laid out three intentions in Anthropic's case study on the company. The broad goal concerned adtech, or advertising technology: "We aim to transform the adtech industry by building a deep tech company through AI." On the technical side, he said Advolve was focused on exploring fine-tuning capabilities in order to combine Anthropic's models with its proprietary solutions. On the partnership side, he looked forward to hosting joint events with Anthropic in Brazil that would bring together influential companies to showcase their combined strengths. All three were stated as aims and plans, not as completed work.